**Q: If a Plugin in one of our organization's marketplaces has no installation setting of its own, where can I see what it gets? For some marketplaces the field I'm looking at is just null.**

Look at `default_installation_preference` on each item returned by the `anthropic_beta_plugin_marketplaces` data source in the Anthropic Terraform provider. For an organization plugin marketplace, it is the organization-wide setting that applies to every Plugin in that marketplace with no setting of its own. The named values are `required`, `auto_install`, `available` and `not_available`.

The attribute is null for a member's personal plugin marketplace, which explains the nulls you see. Allow for other strings as well, because a value the API does not yet name is returned as stored.